**Which Claude Code skills can't run `!` commands or shadow local commands**

Some skills in Claude Code are kept from running `!` commands or expanding `@` files in their bodies on the user's machine. The same skills can't shadow a local command or an MCP prompt, and their descriptions are both sanitized and labeled. These limits were introduced in version 2.1.228 as a hardening measure, and they apply to skills synced from claude.ai.